**I've seen plenty of generated payment code that only covers the happy path. Does the SumUp plugin for Claude deal with failures and testing?**

Its marketplace listing says that it does. The wording there is: "Every implementation includes failure handling strategies and validation test plans." By that account, an integration built with the SumUp plugin for Claude comes with two things beyond the successful payment flow: strategies for handling failures, and a test plan for validating the work. The listing makes the statement about every implementation, without limiting it to terminal or online flows. It also says that the endpoint specifications provided by the SumUp plugin come with retry and error handling.